**Our deploys take the service down for a short while. How many chances does a Managed Agents webhook get, and how far apart are they?**

Each event gets up to three delivery attempts per endpoint. The wait between attempts follows jittered exponential backoff, ranging from 5 to 120 seconds, so you can't predict exactly when a retry will land. There is one exception: a response that triggers auto-disable of the endpoint, such as a `3xx` redirect, is never retried. If your downtime outlasts the final attempt, Anthropic drops the event with no notice, so after a long deploy, list or fetch the resources you track to catch up. Retries carry the same `event.id`, which lets you dedupe them.